When can a rolled-back deployment of self-hosted Claude Managed Agents resume deleting the `/workspace` files of idle sessions? One deciding factor is the release that is now running. On some older releases, idle cleanup can remove files that are still needed, so it has to stay off until the next upgrade, however much time passes. The releases under this rule are 0.17.x and earlier.